One codebase, two homes: a crossword-clue checker that Wanjiru edits on her laptop also runs automatically in her team's build pipeline after every merge. She had planned to give both places the same credential and asks whether that is the intended setup.

On Claude Platform, the way to authenticate to the Claude API depends on where the code runs.

- **Local development:** signing in with the `ant` CLI, Claude Platform's command-line tool, is recommended. The command is `ant auth login`.
- **CI, or a server with an identity provider:** set up Workload Identity Federation instead.

So Wanjiru signs in with the CLI on her laptop and configures Workload Identity Federation for the pipeline. The quickstart also offers an API key as an alternative to the CLI sign-in. With that option she would create a key and put it in the `ANTHROPIC_API_KEY` environment variable, which the Anthropic SDK and the CLI read automatically.